**Weekly digest job: the articles are already fetched**

*A scheduled script collects thirty internal articles and wants one cited summary from Claude. A colleague insists search results only come from tools. True?*

Your colleague is mistaken as far as the Messages API goes. It also accepts top-level search results, called Method 2, where `search_result` blocks go straight into the user message with no tool call.

Three situations favor this method. The first is content your application has already fetched. The second is processing many search results at once as a batch. The third is testing citation behavior against content you already know. Your digest matches the first two.

Enable citations on all thirty blocks, because mixed settings cause an error. The tool-only rule does hold for Managed Agents, which accepts `search_result` blocks only in tool results.